Getting two people into the same session was the first milestone for an engineer building a remote guitar-lesson app in Flutter. She now needs sound, picture, sharing and text messages, and the app must react to what happens during the lesson.

The Zoom plugin, a partner-built Claude plugin in Anthropic's knowledge-work-plugins GitHub repository, covers this stage in its recommended Zoom Video SDK workflow for Flutter. After `joinSession(joinConfig)`, the app uses the audio, video, share and chat helpers, and step four of the workflow starts the audio, video and share flows through them. The app then handles `EventType` callbacks. This event-handling step, number five, covers participant and session events as well as quality telemetry.

Her remaining in-session work therefore has two parts: using the helpers for media and chat, and writing handlers for the `EventType` callbacks, with quality telemetry included in that handling.